Artifacts in the Claude for Legal gallery each open with an example. An artifact is an interactive tool, such as a tracker or dashboard, made here for a specific legal task. According to Anthropic's changelog, the example lets a user see how the work comes together first. The user can then adapt it by adding their own data and connectors.